No proxy sits in front of a small music-practice coach that targets Claude Sonnet 5.5, yet its deliberately corrupted test conversation sailed through with no reported loss of reasoning. The developer needs a checklist.

The test was the `drop_block_probe.py` self-test for preserved thinking, which expects the API to drop a `thinking` block after an earlier message is edited. With no drop, the probe prints `NOT WIRED` and exits 1. Apart from a gateway stripping data, four causes can keep the check from running:

- The model id is wrong. The check applies only to models with preserved thinking.
- The platform lacks the thinking-binding controls.
- The beta header is missing. The value is `thinking-binding-controls-2026-08-01`.
- The field is misspelled.

Until the edited replay shows a `thinking_dropped` entry with `reason: "prefix_binding_mismatch"`, no break count from this setup means anything.